**What's the difference between Claude Mythos 5.1 and 5.2 on Bedrock as far as IDs go, and what does "limited availability" mean for them?**

On Amazon Bedrock, Claude Mythos 5.2 has the base model ID `anthropic.claude-mythos-5-2` and is listed with the `global`, `us` and `eu` routing prefixes. Claude Mythos 5.1 is `anthropic.claude-mythos-5-1`, listed with `global` and `us` but without `eu`. Neither one is listed with `jp` or `au`.

Limited availability applies to both models. They can be used only by organizations that have been verified through one of Anthropic's verification programs, such as the Cyber Verification Program. Having an ID like `us.anthropic.claude-mythos-5-2` in your code is not enough if your organization hasn't been verified.